`--beta managed-agents-2026-04-01` is the flag that the `ant` CLI needs when `ant beta:files list` is filtered with `--scope-id`. The `--scope-id` option restricts the listing to the files of one session in Claude Managed Agents, which is in beta. With the session's ID stored in a shell variable named `SESSION_ID`, the command is:

```bash
ant beta:files list --scope-id "$SESSION_ID" --beta managed-agents-2026-04-01
```